A platform engineer at a logistics firm is writing Terraform outputs for the company's Slack setup and wants to know which parts of the reply-mode source information have fields worth reading. She uses the Anthropic Terraform provider, which is in public beta, and its `anthropic_beta_claude_tag_slack_workspace` resource, which represents a Slack workspace the organization has connected.

Under `sources.reply_mode` the resource has six nested schemas: `default`, `slack_channel`, `slack_default`, `slack_grid_channel`, `slack_parent_channel` and `slack_workspace`. Two of them, `default` and `slack_default`, list no attributes, so there is no field inside them for her outputs to reference. The other four do list attributes, and every one of those attributes is read-only. She can read values from `slack_channel`, `slack_grid_channel`, `slack_parent_channel` and `slack_workspace`, but she cannot assign them in her configuration.